"Working at the frontier: How Rakuten builds agents overnight with Claude Fable 5" is a customer article that Anthropic published on July 20, 2026. It features Yusuke Kaji, General Manager of AI for Business at Rakuten, who had been testing Claude models since September 2024. The article sets out why Kaji considered Claude Fable 5 a step change for long-running enterprise agents.